# Decision guide: trying a plugin with a few people first in Claude

You run a Claude organization and want a small set of colleagues to use a plugin in claude.ai and Cowork before everyone gets it. The right method depends on your plan.

## If you're on Enterprise

Use a user group. Enterprise lets a group have its own availability for a plugin, meaning its own setting for whether the plugin is hidden, installable, installed by default, or required. The pilot team can have the plugin installed by default while the rest of the organization doesn't see it.

## If you're on Team

Team has no group setting, so pilot through sharing:

1. Make sure the switch named **User-created skills** or **Members can create plugins** is on.
2. Go to your plugins page at `https://claude.ai/customize/plugins/yours` and upload the plugin to your own account with **Add > Upload plugin**.
3. Share the plugin with the specific people in the pilot.
4. When the pilot is done, add the plugin for the organization and set its availability.

## Sharing compared with publishing

Sharing sends a plugin to chosen people. **Publish to org** sends it to the organization's library, under the **Publishing** setting. If nobody has chosen a value for that setting, Team uses **Open**, and Enterprise uses **Requires review** (or **Open** for some organizations). Under **Open** there is no review step, and where the organization scans what members publish, the plugin goes live once the security scan passes. For a limited pilot on Team, share the plugin and leave publishing aside.